**Q: I'm a bit puzzled. Claude Code already has `/goal`, so why would Anthropic publish a whole repo of hooks for long-running agents? Which one am I supposed to use?**

The anthropics/cwc-long-running-agents repo exists to make the mechanisms visible. Claude Code's `/goal` command packages a loop in which a separate fast model checks your completion condition after every turn. The repo ships the same underlying primitives as short, readable hooks and a subagent, so you can see how each mechanism works and assemble a harness tuned to your project. As for choosing, the README doesn't pick a winner: it recommends trying both the in-product features and a custom harness to see which fits your workflow.